How can you see that an environment key was stored after installing the self-hosted Claude Managed Agents server on Kubernetes? Run `kubectl -n cma-server logs job/cma-server-environment-default` and expect a single line whose start reads `filled Secret cma/cma-environment`. That text gives a namespace and a Secret name. During its install, the `cma-server` chart creates an environment called `default`, and the key for it is written to the namespace `cma`, in the Secret `cma-environment`.